Nothing reaches the network while two builds of Anthropic's Terraform provider are being compared for breaking changes. The reason is a relay placed in front of each provider, which replies to the `ConfigureProvider` call on its own. Hosting both providers behind such relays is the first step in how `tfcompat`, found under `tools/tfcompat` in anthropics/terraform-provider-anthropic, does its work.